An application built on Claude Managed Agents should take its agent and environment IDs from its own config or env vars, plus the deployment ID if the agent is scheduled. A developer copies them over a single time, so the running app has no dependency on the file that `ant apply` uses to remember what it created. That file is `claude-lock.json`, where an ID sits at a key such as `resources["./agents/<name>.md"].id`, matching the path printed in the plan. It stays next to the definitions and is committed with them, since losing it makes the following `ant apply` duplicate the resources.